Suppose a Slack workspace needs new custom instructions for Claude, a channel needs a different default model, or someone has to open on-call setup at `claude.ai/oncall`. On the Enterprise plan, a member without the Owner role can do all three, making the workspace and channel changes at `claude.ai/admin-settings/claude-tag`. That member needs to be a Claude Tag admin, which means their custom role includes the **Claude Tag Admin** permission.